To post its session's events and to read and write that session's memory stores, a dedicated per-session sandbox in a self-hosted Claude Managed Agents environment needs a credential that doesn't arrive unaided. Your launcher supplies it, targeting that sandbox alone; images, shared volumes and logs are off limits as carriers. Two routes exist: an explicit `work_secret=`, `workSecret` or `WorkSecret` argument in the SDK, or forwarding the environment variable `ANTHROPIC_WORK_SECRET`, which holds the work-item secret Anthropic issued.